Two automated jobs at Rafael's company reach Anthropic through outside identities. The older job gets tokens for a workspace its service account never joined, and Rafael expects a newer job, set up for several workspaces, to behave the same way.

The difference depends on how each Claude API federation rule is enabled. A federation rule binds an external OIDC identity to Anthropic and mints an OAuth access token scoped to one workspace. If the rule is enabled through `workspace_ids` or `applies_to_all_workspaces`, its target service account must be a member of that workspace, though it is implicitly a member of the default workspace. A rule carrying only the legacy `workspace_id` binding does not enforce membership.

Rafael can compare these three fields by fetching each rule from the beta endpoint `GET /v1/organizations/federation_rules/{federation_rule_id}`. He needs an `org:admin` OAuth access token for that, not an Admin API key.